Hours, menus, reviews, photos and fuller business information are found on business pages on Yelp. A Claude user who wants that level of detail about a local business, such as a restaurant's menu and hours, can open the page through the Yelp plugin. The plugin's Claude marketplace listing names opening these pages as one of the things a user can do with it.